Leila runs a four-person agency and watches the team's Claude usage closely. A developer wants to replay automated review over a client's old pull requests, and Leila asks what it will consume and whether the figure on screen is a hard ceiling.

The developer means `/eval-builder` in Claude Code, which tests `/code-review` against past bugs. It is in public beta and needs a Claude subscription and v2.1.346 or later. Two activities count toward usage: building the test set of past pull requests, and running the eval on it.

Before each run, Claude shows the number of reviews and the run's cost limit, and the developer approves the run to start it. The total can be higher than that limit, so Leila shouldn't treat it as a cap on overall spending. By default each pull request gets three reviews at `high` effort.